**Fallback credit: beta header and model list**

Fallback credit is a beta feature of Claude Platform. After a refusal, it lets a retry on a fallback model redeem a token for cache that the first model read. Requests opt in with a beta header:

```text
anthropic-beta: fallback-credit-2026-07-01
```

Ten models are supported: `claude-fable-5-2`, `claude-mythos-5-2`, `claude-fable-5-1`, `claude-mythos-5-1`, `claude-fable-5`, `claude-opus-5-6`, `claude-opus-5-5`, `claude-opus-5`, `claude-sonnet-5-6` and `claude-sonnet-5-5`.